To test a recipe-scaling feature for commercial bakeries, a developer copied a workload token into a file by hand, went for coffee, and came back to find it no longer worked against the Claude API. The token was a JWT-SVID, the signed identity token that SPIRE issues and that Workload Identity Federation accepts.

SPIRE gives these tokens a built-in default lifetime of 5 minutes. A copied token expires quickly, so a running service needs continuous rotation. spiffe-helper handles this: it connects to the SPIRE Agent socket, requests a JWT-SVID for the audience `https://api.anthropic.com`, writes it to a file, and fetches a replacement before expiry.

Raising `default_jwt_svid_ttl` on SPIRE Server has a ceiling. Anthropic's token-exchange endpoint rejects tokens whose lifetime exceeds the federation issuer's configured maximum, 1 hour by default.